# Design note: update first, then set, for two Claude Desktop on 3P keys

Two managed-configuration changes in Claude Desktop on 3P (third-party deployments) depend on the app version across the fleet. Both call for updating every device before the value is set.

**Requiring the Microsoft identity broker.** `microsoftAuthBroker`, present since 1.19367.0, accepts `auto` (the default: OS identity broker, else the browser), `disabled` (browser only) and `required` (sign-in fails without the broker). With `required`, the Microsoft 365 refresh token remains with the broker. An older version does the opposite of what was intended: it handles `required` as `disabled` and uses the browser. Platform matters too. Windows brokers through Web Account Manager and macOS through the Company Portal SSO extension, while Linux lacks a broker and does not support `required`.

**Blocking MCP servers from Claude Code files.** Having a server in `managedMcpServers` also stops the MCP servers that users and repositories define in Claude Code files. That behavior lasts until January 6, 2027, at the earliest. The explicit control is `strictPluginOnlyCustomization`, added in 19.56994.0, and devices should reach a version that has it, with the key then set, before that date.

```json
{
  "strictPluginOnlyCustomization": ["mcp"]
}
```

This value stops servers from a repository's `.mcp.json` or sub-agent files and from a user's Claude Code files. Plugins' servers keep running, as do servers that users add in the desktop app. `skills`, `agents` and `hooks` are accepted values with no effect.

Where Claude Code managed settings exist, they usually take precedence over this key, and over `allowedPluginMcpServers` and `deniedPluginMcpServers`, unless `parentSettingsBehavior: merge` is in place.